Suppose Claude needs to send `POST` requests to a host that a Claude Tag Bundle already allows with the default methods. A Claude Enterprise organization using the beta Claude Tag API can widen that allow entry without restating its hosts, then confirm the new method list at `domain.match.methods`. In Python, the method for the job is `client.beta.organization.claude_tag.bundles.domains.update`:

```python
client = anthropic.Anthropic()

domain = client.beta.organization.claude_tag.bundles.domains.update(
    "apr_01Tk7mWb4XcQ9dF2yLs8Vn3e",
    bundle_id="capp_011CZkZjLP1cWxj5EtMmdgbq",
    match={"methods": ["GET", "HEAD", "OPTIONS", "POST"]},
)

print(domain.match.methods)
```